**Why Sorbet rejects a string `type:` after the Ruby SDK v2 upgrade**

Passing `type: "text"` to `.new` on a beta Managed Agents text block fails Sorbet type-checking in Claude Ruby SDK v2 (API version `2026-10-21`). Either omit the keyword or use a symbol:

```ruby
Anthropic::Beta::Sessions::BetaManagedAgentsTextBlock.new(type: :text, text: "Hello Claude!")
```

Required one-value fields are typed `Symbol` now. The alias that used to permit a `String`, `Type::OrSymbol`, was deleted along with its enum module, as was `Type::TaggedSymbol`. RBS users see these fields typed as a literal like `:text`, with no per-class `type_` alias.